**Server name labels and first-call permission for MCP tools**

The server name label on a tool call in Claude Code tells you that a Model Context Protocol (MCP) server supplied the answer, as opposed to Claude's built-in knowledge. For a server registered as `claude-code-docs`, the call in Claude's output is labeled with that name. The first time Claude calls a server, Claude Code may ask for permission. If that prompt appears, approve it.